JAKALA, a data and AI company based in Milan, runs Claude on two tracks, according to Anthropic's case study. The first is a productivity layer: Claude Enterprise, deployed to more than 3,000 employees, including data scientists, AI consultants, planners, platform engineers, and corporate functions. The second is a production layer, made up of a network of agents that JAKALA built on the Claude Agent SDK.